**Q: I deployed the Cloudflare Containers demo from claude-quickstarts, and the Worker keeps stopping and refusing my work items. What did I miss?**

The likely cause is the opt-in switch, because the demo fails closed. It hands the environment key to every container, where the agent can read it and use it to claim any session's work. The Worker therefore force-stops and refuses every work item until you set this in `wrangler.toml`:

```toml
ALLOW_ENVIRONMENT_KEY_IN_SANDBOX = "true"
```

The sibling providers among the self-hosted sandbox demos use the same switch for their fallback. Once it is on, the Worker logs a warning each time it starts a container. Enable it only when every session in the environment trusts every other.